To keep the word `Bearer` in front of a credential that travels in a custom header, a self-hosted Claude Managed Agents server needs two settings. `Bearer` is automatic only under `Authorization`, the default header for model gateway credentials, and other headers start with no scheme. Name the header in `inference.credentials.send_as.header` and state the prefix word in `inference.credentials.send_as.scheme`.

```yaml
inference:
  credentials:
    send_as:
      header: X-Proxy-Token
      scheme: Bearer
```